Saga — Project Tracker for AI Agents, a plugin in the Claude marketplace, gives an AI assistant a structured SQLite database. The assistant uses that database to track six kinds of record: projects, epics, tasks, subtasks, notes and decisions. Tracking carries across sessions, and Saga's listing presents the database as a replacement for scattered markdown files.